If people keep reversing the Claude Tag settings that your scripts or Terraform configuration applied through the Claude Tag API, or if you simply want that automation to be the route for changing Claude's settings, an organization setting addresses both needs. It's Claude Tag read-only mode, which restricts hand edits in Slack and claude.ai. The Claude Tag API is a beta offered only to Claude Enterprise organizations.